`prefix_mismatch_behavior` is a Claude Messages API field nested under `thinking.block_binding`, available with the `thinking-binding-controls-2026-08-01` beta header. It sets what happens when a replayed thinking block fails the preserved-thinking check because earlier history changed. Two values are valid, `"error"` and `"drop_block"`, and the field name must be spelled exactly as shown:

```json
"thinking": {"type": "adaptive", "block_binding": {"prefix_mismatch_behavior": "error"}}
```